Bold choices are preferred over safe, muted palettes in the theming advice that Anthropic's AWS re:Invent 2025 demo gives Claude. The core color palette is meant to come from one primary theme, which then shows up across an app's backgrounds, borders, shadows and gradients. This is the "Implementation approach" of the `<use_interesting_themes>` block in `prompts/FRONTEND_AESTHETICS_GUIDE.md`, a file of the archived repository `anthropics/riv2025-long-horizon-coding-agent-demo`.